**How can I tell whether my plugin makes Claude's results any better? And is testing that free?**

Use the eval command in Claude Code, Anthropic's command-line coding tool:

```bash
claude plugin eval
```

It runs eval cases that you write yourself and compares what Claude produces with your plugin against what it produces without it. It does have a cost. Every run is a real model call, so it counts against your plan's usage or adds to your API bill. Factor that in when deciding how many cases to write and how often to run them. For checking only the manifest and component files, the tool is `claude plugin validate`.